**I maintain a copy of the Zoom plugin from Anthropic's knowledge-work-plugins repo and just moved a skill. What upkeep does the plugin expect after changes like this, or after a Zoom SDK update?**

The `general` skill's runbook, `skills/general/RUNBOOK.md`, lists three upkeep items under "Confirm Cleanup + Upgrade Posture." The one that applies right now is to remove stale route links whenever skills are renamed or moved, since `general` is the hub that routes to other product skills. A second item is to keep `.env` key references centralized in the environment variable reference docs. The third is tied to Zoom's releases: refresh the compatibility notes after each major SDK/API update cycle.